User profile IDs, the `uprof_` values that attribute Claude requests to an end customer, normally travel in the `anthropic-user-profile-id` header. Amazon Bedrock differs: the ID goes in the request body instead of that header. Claude Managed Agents is another exception, because its sessions ignore user profile IDs. Code that supports these surfaces can't assume the header approach used on the Claude API carries over to them.